A shipyard's weld-report analyser tracks stages with a stack: push when one begins, pop when one ends. It works today, and a reviewer asks whether it will keep working.

It may not. A dynamic workflow run in Claude Managed Agents (beta) declares `phases`, each with an `id`. Today the list is complete and phases run singly, in list order, each at most once, but the API doesn't promise any of that. Robust code links each `workflow_run.phase_ended` to its start through `phase_started_id` instead of position, and identifies phases by `id`, since names aren't guaranteed unique. It tolerates an empty list, several open phases and a started phase that isn't listed.

```python
# Python; created and event are parsed JSON
names = {p["id"]: p["name"] for p in created["phases"]}
pid = event["workflow_run_phase_id"]
label = names.get(pid, pid)  # fall back to the id
```